The `cursor` field, which marks a position in an event stream, is optional and nullable wherever it appears in the MCP Events extension (SEP-3415, Final, created 2026-10-05): requests, responses and delivered payloads. Its absence MUST be handled exactly like an explicit `cursor: null`. Senders MAY leave it out, and receivers MUST NOT fail when it is missing. The rule runs in both directions. An emit-only server without replay history may never emit the field, a client with nothing persisted may omit it on subscribe or poll, and each is conformant.